Marisol runs the outbound web proxy at a transportation agency. She has noticed that nothing stops a person at an office desk from signing in to Claude for Government with an account issued by a different agency, and so far her only control has been a reminder email.

Tenant restrictions in Claude for Government are built for IT and network administrators in her position. They limit which tenants can be reached from the agency's network. Marisol configures her proxy to add an `Anthropic-Allowed-Tenant-Ids` header to every outbound request to Claude for Government, listing the IDs of the tenants she allows. Claude for Government then refuses any request that authenticates as a tenant missing from that list. The restriction covers only traffic that passes through her proxy, because a request without the header is not restricted.